The viaNexus vAST MCP (Model Context Protocol) server lets AI agents search and fetch two kinds of data: NexusCore, the bundled reference data, and NexusEdge, the premium datasets from partners. Agents can query real-time quotes, historical stock prices, financial statements, analyst forecasts, news and EIU global macroeconomic indicators. Corporate events are covered as well, namely dividends, splits, spinoffs and IPOs.